A technical writer, Beatriz, begins each Claude Code conversation by pasting her style rules. She also runs a nightly non-interactive job that needs a completely different system prompt, which she keeps in a text file.

Two command-line options from July 2025 cover these cases, and they differ in both effect and mode. Version 1.0.51 (July 11, 2025) made `--append-system-prompt` usable in interactive mode, not just with `--print`/`-p`, so Beatriz can add her style rules to the system prompt when she launches a normal session. Version 1.0.55 (July 23, 2025) added `--system-prompt-file` to override the system prompt in print mode, the mode started with `--print` or `-p`.

One option appends and the other overrides. Because `--system-prompt-file` was introduced for print mode, it suits her nightly job.